Two quiet sessions can meet different fates in self-hosted Claude Managed Agents on Docker Compose. One has sat idle with nothing pending for more than 7 days since its last turn, so its volume is removed; if it resumes, its repositories are cloned again and every other file is gone. The other still has all its files after the same stretch of time. The difference is that the second session is waiting for your client or a worker to answer a tool call.